`oauth2.TokenSource` and `GoogleCloudBackend.fromEnv()` mark the places where the Go and Java SDKs differ from the others on Claude Models on Google Cloud (Anthropic managed). In Go, the token provider option takes an `oauth2.TokenSource`, and the client caches the token until it expires. In Java, `GoogleCloudBackend.fromEnv()` reads Application Default Credentials together with the environment variables for project, location, workspace ID, and base URL.